**A lost directory sync credential in Claude for Government**

Only the last few characters of each token are visible in the token table on Claude for Government's Identity and access page, so a misplaced value cannot be read back from there. The remedy is to generate a replacement and revoke the original. To avoid this, a tenant administrator pastes the value into the identity provider right after creation and clicks Done only afterward, because that moment is the single full display of a SCIM secret token.